A teammate can change what one of Claude's access packages contains, yet is refused when trying to attach that package or detach it in claude.ai or Slack. The package is a Claude Tag Bundle, which gives Claude access to things like repositories. The split between allowed content edits and blocked attachment changes comes from Claude Tag read-only mode, used alongside the Claude Tag API, a Claude Enterprise-only beta.